Staff at a municipal library ask their reference chatbot who won this season's literary prizes, and it cannot say, because the announcements came after the model's knowledge cutoff. Librarians also want to see where each answer came from.

Claude Platform's web search tool addresses both complaints. It gives Claude direct access to real-time web content, so questions about recent matters can be answered with up-to-date information, and the response carries citations to sources taken from the search results. On the Messages API, the developer adds the tool to the request, shown here with the Python SDK and the basic version, `web_search_20250305`:

```python
client = anthropic.Anthropic()

response = client.messages.create(
    model="claude-opus-5-6",
    max_tokens=4096,
    messages=[{"role": "user", "content": "Which novels won major literary prizes this month?"}],
    tools=[{"type": "web_search_20250305", "name": "web_search"}],
)
print(response)
```

With `claude-opus-5-6`, as with other supported models, Claude determines from the prompt when a search is needed.